# Pull request: answer every block when a desktop action fails

**Service:** a Python agent on the Claude Messages API, using `claude-opus-5-6` with `computer_toolset_20260801` as its only tool.

**Problem.** Claude can return several `tool_use` blocks in one response, which is called a batch action. Our executor returned as soon as an action raised an exception, so later blocks had no result. The API rejects any request that leaves a block unanswered with `invalid_request_error`. A loop that handles only the first block hits the same error on its next call.

**Change.** `content` is the response content as dictionaries. `HANDLERS` is our own table of functions that act on our virtual machine.

```python
HALT = "Not executed: an earlier computer action in this turn failed."

def run_batch(content):
    results, failed = [], False
    for block in content:
        if block["type"] != "tool_use":
            continue
        result = {"type": "tool_result",
                  "tool_use_id": block["id"],
                  "toolset_name": block["toolset_name"]}
        if failed:
            result.update(is_error=True, content=HALT)
        else:
            try:
                handler = HANDLERS[(block["toolset_name"], block["name"])]
                result["content"] = handler(block["input"])
            except Exception as exc:
                failed = True
                result.update(is_error=True, content=f"{block['name']} failed: {exc}")
        results.append(result)
    return {"role": "user", "content": results}
```

**Notes for reviewers**

- The lookup key is the toolset name together with the member name, and the handler receives the block's `input`.
- Execution follows `content` order and ends at the first failure. A `type` after a failed click would be unsafe, because it enters text into whatever the click was meant to focus.
- Successful actions keep their normal results, the failed one gets `is_error: true` with a description, and each later one gets `is_error: true` with `HALT`. Claude uses these to see what succeeded, failed and was skipped before it replans.
- Do not reword `HALT`, since the text must be exact. The browser use tool has its own halt text.